Self-serve users and enterprise customers of Descript were matched with different Claude models in January 2026. For the self-serve group the default was Claude Sonnet 4.5, and for the enterprise group the model was Claude Opus 4.6. This split came as part of the major updates that Descript, the video editing company, shipped that month to its editing agent, Underlord.